**SEP-2549 caching fields need no capability negotiation**

`ttlMs` and `cacheScope` are the two caching fields that SEP-2549 adds to Model Context Protocol (MCP) results from `tools/list`, `prompts/list`, `resources/list`, `resources/read` and `resources/templates/list`. The first gives the freshness period in milliseconds, and the second says who may cache the response. Under the proposal, no capability negotiation is required for either one. SEP-2549 was created 2026-04-09 and is Final, preserved as a record of the accepted design; the current MCP specification and its changelog hold the authoritative requirements.